The Claude Gateway Terraform (Cloud Run) example, found at `examples/gateway/gcp/terraform/` in anthropics/claude-code, is made up of five files:

| File | What it does |
|---|---|
| `versions.tf` | Pins the google and random providers |
| `variables.tf` | Declares all inputs, with defaults matching those of `setup.sh` |
| `main.tf` | Defines the resources |
| `outputs.tf` | Exposes the service URL, OAuth redirect URI, service account and DB info |
| `terraform.tfvars.example` | Template that the user copies to `terraform.tfvars` and edits |